**I thought `message.content` was a plain string. How do I get Claude's answer out of it in Python?**

In a Messages API response, `message.content` holds content blocks, and each block has a `type`. Pick the first one whose type is `"text"` and read its `text`:

```python
import anthropic

client = anthropic.Anthropic()

message = client.messages.create(
    model="claude-haiku-5-5",
    max_tokens=1024,
    output_config={"effort": "low"},
    messages=[
        {
            "role": "user",
            "content": "Summarize this customer feedback in 2 sentences: [feedback text]",
        }
    ],
)
print(next(block.text for block in message.content if block.type == "text"))
```

The generator expression on the last line walks through the blocks and passes over any whose type isn't `"text"`. Wrapping it in `next(...)` stops at the first match, so what gets printed is the text of that first text block, here the summary written by Claude Haiku 5.5.